Thinking off, as a latency lever on the Claude API, removes thinking tokens but does not always remove the reasoning. Some Claude models move that reasoning into the visible reply once thinking is disabled. The behavior depends on the model, so it has to be measured on the one in use. A measurement of the latency gain therefore tracks output tokens alongside seconds, because a reply that grows gives back part of the time saved.